**`McpServerStatus`: required fields and status values**

`McpServerStatus` is the Python Agent SDK `TypedDict` that reports on an MCP server inside the response from `ClaudeSDKClient.get_mcp_status()`. Two of its fields are always present: `name`, the server name, and `status`. The `status` field has the type `McpServerConnectionStatus` and holds one of five strings.

```python
name: str
status: McpServerConnectionStatus  # "connected" | "failed" | "needs-auth" | "pending" | "disabled"
```